**Q: What did Anthropic add to Claude Cowork in August 2026 for working with websites?**

On August 26, 2026, Anthropic announced a browser built into Claude Cowork on the Claude desktop app. When a task you give Claude needs a website, this browser opens in the side panel of the app. Claude then works in it directly: it navigates webpages, reads what is on them, clicks, and types. The browser belongs to Claude and is separate from the one you use yourself, so you can hand off the web part of a task and stay where you are while Claude carries it out.